After comparing a new statute with company practice, a privacy team lead finds nothing to change. He asks whether there is any point in keeping a write-up of an empty result.

The reg-gap-analysis skill, which belongs to the privacy-legal plugin in Anthropic's claude-for-legal repository, says there is. Even when the conclusion is "no gaps, we're compliant," the document still gets written, because it is useful evidence later that the team looked.

The output is saved as a dated markdown document. When the analysis does find gaps, the remediation plan table, which lists each gap with its fix, owner, due date and status, becomes a tracker:

```markdown
| Gap | Fix | Owner | Due | Status |
|---|---|---|---|---|
| [gap] | [specific fix] | [name] | [date] | [ ] |
```

The status is updated as items close.